**`pending_share_created` (Compliance API activity)**

`pending_share_created` is a compliance activity returned by the Claude API at `GET /v1/compliance/activities`. It records that a pending share of a project or skill was created for an email address that is not yet a member of the organization. Four string fields describe the share:

- `invitee_email`: the address the share was created for.
- `resource_id`: the tagged ID of the shared resource.
- `resource_type`: the type of resource being shared.
- `role`: the role that will be granted when the invitee joins the organization.